**If I configure one channel in Claude Tag, I assume that overrides everything I set for all of Slack. Correct?**

Only the model gets replaced. In Claude Tag, a workspace or channel inherits whatever is set above it. Its own instructions and access add to what it inherits, while its own model replaces the inherited one. A channel with its own instructions and an extra connector therefore still has the instructions and access from above, but a channel with its own model uses that model.

You choose the level on the **Channels** tab under **Claude's access** at `claude.ai/admin-settings/claude-tag`. Select **Slack** to change how Claude works in every workspace and channel, or select a single workspace or channel to change it in that one place.